**Keeping an agent's files across sandbox restarts**

An agent's working tree and downloaded skills need somewhere to persist when its sandbox restarts partway through a session. The Modal demo in Anthropic's `anthropics/claude-quickstarts` repository, which runs managed-agent sessions in Modal Sandboxes, keeps them under `/workspace`. The persistence holds across restarts for the same session only, since the storage mounted at that path is a per-session `modal.Volume`.